Staging changes, checking status and committing are the only three git operations named in the tool list of the commit command in Anthropic's claude-agent-sdk-python repository. Each is written as a Bash pattern, and together they form the `allowed-tools` value in the file's frontmatter (its opening settings block):

```
---
allowed-tools: Bash(git add:*), Bash(git status:*), Bash(git commit:*)
description: Create a git commit
---
```

This limit belongs to the Claude Code slash command defined in `.claude/commands/commit.md`.